**A secret swapped without the Claude Tag API**

When a Claude Tag Bundle credential gets a new secret by a route other than the Claude Tag API (beta, Claude Enterprise organizations only), the Activity Feed notes two IDs for it. The credential's `id` after the replacement goes in `credential_id`, and the earlier one goes in `previous_credential_id`. The event that reports this is `ccr_agent_proxy_credential_rotated`.